Putting a cost code on a Claude chat, a Claude Code session, or a Cowork task takes two steps in the Claude Enterprise beta announced on December 11, 2026. First, the user calls up tags, either through the message box's + menu by choosing Tags or by typing a command. Second, the user selects a value. The typed command for the first step is /tags.